**What the Contextual Embeddings guide combines**

"Retrieval Augmented Generation with Contextual Embeddings" is a Capabilities guide in the Claude Cookbooks. Contextual embeddings are made by adding relevant context to each document chunk before embedding it. The guide teaches how to use them with three other methods, namely semantic search, BM25 search, and reranking, in order to improve the performance of a retrieval-augmented generation (RAG) system.